**When cases flip with no related prompt change**

Sometimes a test case fails in one eval run and passes in the next although its instruction was never edited. That happened with Claude Haiku 4.5 in August 2026, when three `schedule_status` failures in the Meridian demo disappeared after edits that left that field's line alone. Answers to an identical case can vary between runs, so a single score is not reliable evidence. The safeguard given in Claude Academy's Introduction to Evals course is at least two runs of each setup.